DeepResearch Bench II grades research tasks with a rubric score, and Anthropic ran two Claude Fable versions on it at three effort levels. Claude Fable 5.2 scored 54.5% at `low` ($1.49 USD per task), 55.0% at `medium` ($2.16 USD) and 57.7% at `high` ($4.82 USD), and its `medium` result was not measurably above `low`. Claude Fable 5.1 scored 60.5% at `low`, 60.5% at `medium` and 63.0% at `high`. Because effort affects research tasks to a varying degree, measure the model you ship.